If another organization owns the key, the 403 wording that code in a `limited` Claude Managed Agents cloud sandbox receives depends on the resource it asked for. A memory store, memory, or memory version request gets a message starting `This credential's organization is not allowed from this sandbox or network.` A vault or vault credential request gets one starting `The organization that sent this request is not allowed from this sandbox.` Moving the request outside the sandbox fixes either. The Managed Agents beta header is `managed-agents-2026-04-01`.